**Q: The equity research tear sheet from the S&P Global tear-sheet skill is one page unless I ask for more, correct?**

Correct. The Equity Research Tear Sheet defaults to 1 page. The skill's reasoning is that equity research tear sheets are conventionally single-page and "density is the point." If you request more space, it extends to 2 pages.

To decide what fits, the skill lists its sections in priority order. The first four are Company Header, Business Description, Valuation Snapshot and Consensus Estimates. When the document is constrained to one page, Claude is told to cut from the bottom of that list, so the lower-priority sections are dropped first. The skill is part of the S&P Global partner-built plugin in the GitHub repository anthropics/financial-services.